Linked Identity Terms is the title of the terms that cover signing in with Claude, a beta feature. Acceptance is part of creating the OAuth app in the Claude Console: after entering the form's values, you select a checkbox. Selecting it accepts the terms on behalf of your organization. They are published at https://www.anthropic.com/legal/linked-identity-terms.